Structured outputs cover fourteen models outside the Claude 4 series: `claude-opus-5-6`, `claude-opus-5-5`, `claude-opus-5`, `claude-sonnet-5-6`, `claude-sonnet-5-5`, `claude-sonnet-5`, `claude-haiku-5-5`, `claude-fable-5-2`, `claude-fable-5-1`, `claude-fable-5`, `claude-mythos-5-2`, `claude-mythos-5-1`, `claude-mythos-5` and `claude-mythos-preview`. The Claude Platform feature holds responses to a developer's schema. Anyone using Claude 5.5 or an earlier model should consult the separate guidance for those models.